**Is there anything from Anthropic showing how their own staff actually use Claude in Slack? I'd like to see real usage and not just a feature list.**

Yes. Anthropic published an on-demand webinar called "How Anthropic works with Claude Tag in Slack". Claude Tag is the Claude that Anthropic staff work with as @Claude in Slack. In the session, the people who built Claude Tag and use it show how they work with it, including the channels it lives in and the prompts they use. The featured speakers are Cat Wu, Head of Product for Claude Code at Anthropic, and Alexander Bricken, a Member of Technical Staff at Anthropic.